`bedrock-mantle:CallWithBearerToken` and `bedrock-mantle:CreateInference` are the two IAM permissions needed for a bearer token (an Amazon Bedrock API key) to work with Claude in Amazon Bedrock. Both must be held by the IAM identity whose permissions the token carries. The requirement is the same for short-term tokens and long-term tokens.